**Valid `citations.enabled` combinations, with and without web search**

`citations.enabled` on a Claude API `search_result` block (your own content, supplied with a source and title) has a small set of legal states per request:

| Request | All enabled | All disabled | Mixed |
| --- | --- | --- | --- |
| Web search tool not enabled | Allowed | Allowed | Error |
| Web search tool enabled | Required | Not allowed | Error |

The web search tool gives Claude current web content with cited sources. Its presence in the same request removes the "all disabled" option. Since citations on search results default to off, blocks that never set the field do not meet the requirement.